A call to `pause` on `client.beta.deployments` is the right tool for any temporary stop of a scheduled deployment (an agent fired by cron) in Claude Managed Agents (beta header `managed-agents-2026-04-01`). It suppresses scheduled triggers from that moment forward and does not interrupt sessions that are already running. `unpause` undoes it. `archive` has no such counterpart, since it is terminal and the deployment cannot be modified afterward. In the Python SDK:

```python
client.beta.deployments.pause(deployment.id)
# later
client.beta.deployments.unpause(deployment.id)
```